**`503` from the Artifact version download**

Status `503` from `GET /v1/compliance/apps/code/artifacts/{artifact_id}/versions/{version_id}`, the Claude Compliance API endpoint that streams one version of an Artifact, means the content can't be served right now. One cause is that the content's upload is still in progress, and another is that the upload was abandoned. A client that receives this status should retry with backoff.